"If I change one thing, do I have to resend everything else?" Tomás, a contractor maintaining integrations for a chain of bike shops, asks this before touching a webhook endpoint that someone else configured. He worries that leaving a field out of his request will wipe its current value.

It will not. In the Claude API's beta Organization endpoints, an organization webhook endpoint is updated with a `POST` to its own path:

```
POST /v1/organizations/webhooks/{webhook_endpoint_id}
```

Only the fields that the request sends are changed, so whatever Tomás leaves out stays as it is. He can send just the field he means to alter. If he wants to check the endpoint before or after the update, `GET` on the same path retrieves it by ID.